**Q: If I launch the `ant` worker with only my environment ID and key, what settings am I getting?**

The `ant` CLI worker for self-hosted Claude Managed Agents (beta) falls back to four defaults:

- `--workdir .`: skills are downloaded to the current directory, and tools read and write files there.
- `--max-idle 60s`: the worker waits 60 seconds on an idle session.
- `--max-concurrent-calls 1`: a session's tool calls run one at a time.
- `--log-format text`: logs are written as text.

Written out, those defaults look like this:

```bash
ant beta:worker poll --workdir . --max-idle 60s \
  --max-concurrent-calls 1 --log-format text
```

Switch to `--log-format json` when logs go to structured log ingestion. A poller with an `--on-work` script ignores `--max-idle` and `--max-concurrent-calls`; pass them to the `ant beta:worker run` command that the script starts.